**Replacing the tunnel token on a Kubernetes install of MCP Tunnels**

Two different credentials are involved in rotating a tunnel token for MCP Tunnels, which is in private beta: the tunnel token being replaced, and a Tunnels API token. Unlike ordinary config upgrades, rotation needs a newly generated API token, which must be revoked after the upgrade finishes. Bump `tunnel.tokenVersion` in `values.yaml`, then run:

```shell
read -rs API_TOKEN && export API_TOKEN

helm upgrade mcp-tunnel \
oci://us-docker.pkg.dev/anthropic-public-registry/charts/mcp-tunnel \
--version 0.1.0 \
-n mcp-tunnel \
-f values.yaml \
--set api.token="$API_TOKEN"
```